Someone has to obtain the setup file and connect the bucket when a team on Claude Models on Google Cloud (Anthropic managed) adopts Google Cloud Storage for Enterprise Frontier Safeguards (in beta). Both tasks belong to an Organization Admin in the Claude Console. To find the right person, identify the Google Cloud project whose organization will use this bucket, then look for whoever has `roles/claude.admin` on it.